An engineer at a real estate firm is building virtual property tours on Zoom. She has her credentials and a meeting number, and she needs to know which fields go inside the signed pass that lets a buyer join.

That pass is a JWT (JSON Web Token), and its fields are called claims. The Meeting SDK authorization reference in the Zoom plugin from Anthropic's knowledge-work-plugins repository lists six claims for a Zoom Meeting SDK payload. `sdkKey` holds the SDK Key, and `mn` holds the meeting number. `role` is 0 for a participant and 1 for a host. `iat` is the issued-at timestamp, `exp` is the expiration timestamp, and `tokenExp` is the token expiration timestamp.

```javascript
const payload = {
  sdkKey: SDK_KEY,
  mn: meetingNumber,
  role: role,
  iat: iat,
  exp: exp,
  tokenExp: exp
};
```

In this example from the reference, `tokenExp` takes the same value as `exp`.